# First-week notes for an engineer joining an EFS integration team

Welcome. Our product offers Enterprise Frontier Safeguards (EFS) to customers on Claude Platform, and you'll meet credentials in three places.

**On your laptop, onboarding a customer.** Onboarding calls are the user profile and eligibility list calls. On your own machine, make them with CLI sign-in. You don't need to hunt for a particular workspace, because a credential for any workspace in the organization that carries our customers' traffic is accepted for these calls.

**In deployed code, onboarding a customer.** A workload uses a Workload Identity Federation token for the same calls, and that token needs the `workspace:developer` scope.

**Anywhere, sending Messages API requests.** Here the workspace matters. The request travels through the workspace that its credential acts on, and if that's the wrong workspace, the request can still succeed with no EFS applied. A normal-looking answer tells you nothing about which path it took.

From the CLI, sign in under a profile for the workspace you intend to use, activate the profile, and check the result:

```bash
ant profile activate <profile>
ant auth status
```

Make `ant auth status` a habit before you test, especially if you keep several profiles.

From a workload, look at the federation rule. When the rule covers more than one workspace, set `workspace_id` in the federation token exchange, which selects the workspace for Messages API requests made with that token.

One common early mistake is to onboard a test customer successfully under one profile, then send Messages API requests without switching to the profile for the EFS workspace.